`file_id` is one of two forms, base64 being the other, that should replace a URL when the hosted content might change during a Claude API conversation with preserved thinking. For URL files the API compares the bytes it fetched, so an update on the server alters an earlier message and can invalidate the thinking that follows it. The choice belongs at the start: send the `file_id` or base64 data beginning with the first request, rather than starting on a URL.